**Could a project's settings redefine a variable and get past my MCP allowlist?**

If my Claude Code `allowedMcpServers` entry contains `${VAR}`, what stops a repo's settings file from setting that variable to something else?

In Claude Code v2.1.219 or later, the two sides of the match read different environments. The server's configured value expands from the live process environment, as the rest of `.mcp.json` does. The policy entry expands from a pinned environment, so a variable that a project or user settings file sets can't alter what your allowlist entry means.

The pinning has a limit: any variable the entry references still takes its value from the shell that launched Claude Code. For `serverUrl` and `serverCommand` entries that you count on for enforcement, write literal URLs and commands with no variables.